# Code review: a cleanup runbook for Claude Code session data

An administrator submitted a runbook for removing a developer's local Claude Code data. Its only step was this command:

```bash
claude purge --all --yes
```

**Comment 1: stop background sessions first.** The purge should follow a command that stops them:

```bash
claude daemon stop --any
claude purge --all --yes
```

**Comment 2: add preconditions.** Sign in as that developer, quit Claude Desktop completely, and exit all Claude Code sessions in terminals and editors. Prompts newly typed into a still-open terminal session get saved after the purge. Run both commands in every environment the developer uses, for example Windows and WSL. Dropping `--yes` shows the deletion plan for confirmation.

**Comment 3: handle older versions.** `claude purge` requires v2.1.288 or later. For v2.1.126 through v2.1.287, substitute `claude project purge --all --yes`.

**Comment 4: list what survives.** Each folder in `~/.claude/jobs/` is a background session. Run `claude rm <id>` for each, using the folder's name as `<id>`; the folder remains if Claude Code refuses to delete the session. Pasted text in `~/.claude/paste-cache/`, Cowork data, and the Claude Desktop data folder also survive.

**Comment 5: name the Claude Desktop data folder.** On macOS it is `~/Library/Application Support/Claude`. On Windows, Claude Desktop can leave an older copy behind when it moves its data, so check all of these:

- `%APPDATA%\Claude`
- `%LOCALAPPDATA%\Claude-Data` and the folders inside it
- `LocalCache\Roaming\Claude` and `LocalCache\Local\Claude-Data` in `%LOCALAPPDATA%\Packages\Claude_pzs8sxrjxfjjc` (installer downloaded from Anthropic)
- The same two subfolders in `%LOCALAPPDATA%\Packages\AnthropicPBC.Claude_fnn82j28hfe8t` (Microsoft Store)

**Comment 6: reassigned machines.** If the computer is going to someone else and must be cleared completely, wipe it.